**Q: Before my Messages API call can stick to approved websites, do I have to opt in to some preview or register the list somewhere first?**

No opt-in is listed for it. With Claude's Messages API, the domain restriction travels inside the request: the `web_search` or `web_fetch` tool carries an `allowed_domains` field (reach only these hosts) or a `blocked_domains` field (never reach these hosts). On the tool, the field looks like this:

```json
"allowed_domains": ["example.com", "example.org"]
```

This usage has Available status for all models, and no required beta header is listed for it. The preview you may be thinking of is Managed Agents, a different API whose domain restrictions are in Beta and call for `managed-agents-2026-04-01`.